A crossword-construction app makes two kinds of calls: rewording one clue, and filling a stubborn corner of a grid. The developer wants shallow deliberation for the first and deep deliberation for the second, and is looking for an on/off switch. He also needs to know how word lists will be counted.

Claude Fable 5.2 and Claude Mythos 5.2 have no off position, because adaptive thinking is always on for both. The control to use is the effort parameter, which sets thinking depth. He can send clue rewrites with lower effort and grid fills with higher effort.

For counting, both models use the tokenizer introduced with Claude Opus 4.7. The tokenizer is what splits text into tokens, so his size estimates for `claude-fable-5-2` should come from counts based on that tokenizer.